**Q: In the Month-End Closer template, I assume the worker that reads vendor statements also gets the GL connection, so it can match them against the ledger?**

No, it has no connectors at all. In the Month-End Closer managed-agent template from Anthropic's anthropics/financial-services repository, the worker that handles untrusted documents, such as supporting invoices and vendor statements, is `ledger-reader`. Its toolset is limited to `Read` and `Grep`. It does not have `Write`, `Edit`, `Glob` or `Agent`, and despite its name it has no link to the general ledger (GL). The internal-gl connector, which is read-only, belongs to a different tier, `rollforward` / Orchestrator, and that tier does not touch the untrusted documents.